**Q: I fix typos in old user messages before resending a conversation to Claude. Harmless, surely?**

It can cost you earlier reasoning. Under preserved thinking on Claude Platform, Claude uses thinking blocks from earlier turns only when two conditions hold. First, the current model must be able to read those blocks. Second, nothing before them may have changed, and that covers the system prompt, the tools and the earlier messages.

An edited message is a changed earlier message. Any thinking block that comes after it, meaning the working-through Claude did before writing an answer, is no longer used. The same happens to a block if you alter the system prompt or tools ahead of it.